**The checkmark beside a connector's name in Claude**

A checkmark next to a connector's name in Claude means that Anthropic tested the connector's tools for quality and compatibility and found that it satisfied the Software Directory Policy when it was reviewed. Connectors with this mark carry the Verified label, which signals closer review than a Community connector gets. Users shouldn't read the checkmark as a security audit or a performance guarantee, since the tools remain under the control of the developer who runs the connector and may differ later from what reviewers saw.